**Q: New admin here. If someone falls under two policies that pick different MCP servers, do they lose the servers from the lower-ranked one?**

They keep them. In the Enterprise Admin Console for Claude Desktop 3P, a user with several per-group permission policies gets every managed MCP server that any of those policies selects, whatever the ranking. Suppose the first policy turns Code off and selects the wiki server, while the second sets a token limit and selects the tickets server. A member of both groups ends up with Code off, the token limit, and both the wiki and tickets servers. Each policy can only narrow the organization-wide list of managed MCP servers, so it can't add a server that is missing from that list.